# Review checklist for an organization running sec-default

Claude Code's sec-default mod keeps plugins a person installs (the user tier) from loosening permission verdicts. A reviewer can work through four points.

1. **Know what it touches.** On `$` it calls `settings.read`, `session.info` and `ui.log`, the last for the debug log and the line shown when something held over a person's plugin. For `forceHotReloadPrompt` it uses `ui.ask`, `store.get`, `store.set`, `fs.read` and `fs.write`. With `tool.check`, `fs.stat`, `fs.list` and `env.get` it tells whether a mod repeats a call or writes a settings file or listed mod, and whether the plain prompt (an ask naming nothing that no host answers) holds. Its `next.to` hop to `append` is open only to managed-tier plugins.

2. **Inspect hooks that reopen events.** Hooks above sec-default that spell `next.to(e, "user")` set the reopen's width by matcher and door, read over the dispatch as raised. An inner condition is not checked, so a mod in the same hooks worker can cause the reopen whichever branch ran. When a member above rewrites the argument into such a matcher, the opener's call fails and the hop and rewrite proceed guarded. A RegExp is read only to 65,536 characters; beyond that the reopen is refused.

3. **List trusted plugins that allow.** sec-default may run `tool.check` twice, the second time without the user tier. Built-ins and the organization's prepend or append plugins join both runs, so their allow over a deny rule stands. A prepended one that loosens brings on the second run and executes twice.

4. **Confirm managed policy arrives.** A managed source that was denied, is still pending, or was replaced by an administrator's higher one counts as setting nothing, apart from what the engine takes from every source. `--restricted` is not seen. With nothing set, a person's plugin settles every ask naming nothing, engine safety prompts included.